**Q: When is it worth writing numbered steps for Claude?**

Add step-by-step instructions, also called process steps, when the problem is complex. Four situations call for them:

- troubleshooting complex problems
- decision-making scenarios
- critical thinking tasks
- any situation where you want Claude to consider multiple angles

A report on why a sales team's performance dropped is a typical case, because several causes deserve a look and the steps guide Claude through each one. Process steps differ from output quality guidelines, which list the qualities a response should have. Those guidelines go in almost every prompt, while steps are the extra you add when Claude needs to think through a problem systematically.